**Q: I'm new to agents on the Claude API. If I use the memory tool alongside context editing, does anything actually prompt Claude to write notes before old content disappears?**

Two things can prompt it. First, the memory tool, which lets Claude store notes in files, instructs Claude to save its progress as the work goes on. Second, context editing (the beta feature that clears content such as old tool results) starts clearing at a threshold. When the context gets close to that threshold, the API sends Claude a warning to store anything important before it is removed.

The second prompt depends on the model. Claude Opus 5.6 and Claude Sonnet 5.6 don't receive the warning from the API, so with those two models you should test that the needed details reach memory in time.